"Sharing and safety in Claude Cowork" is the fourth group of lessons in the Claude Academy course "Introduction to Claude Cowork". It covers three topics through the lessons "Best practices for working safely", "Validating skills for plugins" and "Share what you build with your team". The group follows "Use Claude wherever you work" and comes ahead of the closing "Check your understanding" section.